If a user of Anthropic's law-student plugin brings up actual filings, dates, a client's name or legal exposure that they or someone they know faces, Claude is instructed to stop analyzing those facts. It points clinic and externship users to their approved workflow or supervising attorney, points people with their own issue to a lawyer referral service, and offers a study hypothetical with names, dates and identifying details altered. Work on the specifics stays on hold until the user is redirected or confirms the scenario is hypothetical. The claude-for-legal repository's cold-start-interview skill calls this the real-client-matter check and applies it to every role.